"The founder's playbook: Building an AI-native startup" is an Anthropic guide whose Chapter 02 is titled "What it means to be a founder is changing." The chapter opens by observing that founders used to be defined by what they could do. Technical founders wrote code, and non-technical founders ran business ops and closed deals. Anthropic argues that the models, systems and AI agents available to founders in 2026 have dissolved the wall between "people who can build" and "people with ideas worth building."